What remains to be done once an integration on Claude Fable 5.1 has been examined for edits that invalidate earlier `thinking` blocks? Further measurement may need its budget approved. A fix that affects behavior may need an eval first. Or the measured traffic replayed thinking on most turns with no drops, and the answer is "no changes recommended". A Claude API preserved-thinking migration report gives this answer in its final section, titled "Next step / approvals needed".